Elena, a data journalist, opens Claude Desktop and finds a message saying that Auto mode's built-in safety check will end on a given date. She has a story due and worries that she has to stop or change a setting.

She can keep working. Auto mode is the mode in which a safety check reviews Claude's actions and blocks risky ones, and her newsroom runs Claude Desktop on third-party (3P) through its own LLM gateway.

The message calls for action from her administrator, who needs to prepare the organization's gateway and devices before the check ends. Elena passes the message to whoever manages Claude Desktop or the gateway. The date matters: once the built-in check has ended, a session may show **Auto mode can't check actions in this session**, and Code then asks for approval of actions that the check used to review.